Graduate students submit a thesis bibliography, and an agent on Claude Sonnet 5.5 verifies each citation through a long run of lookups, sometimes without a word for many steps.

The harness, the code driving the tool loop, can prompt an update. It counts consecutive tool-calling steps that gave the student no text or progress update. After several in a row, five for example, it appends a turn-scoped system message (in beta), a one-turn reminder, after the latest tool results:

```text
The user hasn't heard from you in a while: say in a few words what you're doing, then continue.
```

At `high` effort, when Claude Sonnet 5.5 has a tool for messaging the user, this produces more frequent updates and shortens the longest silences, with no measurable change in task quality. If the turn remains quiet, the harness stops after two or three reminders.